**Channel or direct message for a new task?**

A product manager has two jobs for Claude in Slack this morning: drafting launch notes that three colleagues will weigh in on, and a personal errand that draws on a tool linked to her own claude.ai account. Out of habit she sends everything by direct message.

In Claude Tag, a team channel is best for shared work the team should see and steer, so the launch notes belong there. A one-to-one DM is best for personal tasks on your own connections, or for data that shouldn't run through a shared channel connection, so the errand stays in the DM.

When more than one place would work, prefer a channel. Claude can draw on channel work in later threads, and teammates can find it, redirect it or build on it. A one-to-one DM sits outside channel and workspace memory, and only she sees it.